**How to connect Gmail to Claude and ask a first question**

The Gmail connector lets Claude work with the email in your Google account. You set it up one time. On Team and Enterprise plans, an Owner or Primary Owner has to enable Gmail for the organization before it appears in your connector list.

1. Go to the Connectors directory at claude.ai/customize/connectors.
2. Find **Gmail** and select it to open its page.
3. Select the button that the page shows, which is **Connect**, **Connect to Claude**, or **Add**.
4. Sign in to your Google account and grant the requested permissions.
5. Back in Claude, check claude.ai/customize/connectors/yours. Gmail is listed there and has no **Connect** button.

After this single setup, Claude can use Gmail in any conversation where you turn the connector on. Select **+** at the lower left of the message box, look for **Gmail** under **Connectors** or **Plugins**, and switch it on.

Now ask something that needs your mail, or ask Claude to write a message. These requests all work:

- "Find emails about the Q4 budget review"
- "Summarize my conversation with the sales team last week"
- "Draft an email to the sales team about next week's review"

Stay in the same conversation to ask for more detail, to have Claude find related threads, or to get a summary of a longer exchange.

By default, Claude doesn't ask before it searches and reads your email once Gmail is connected. Changes such as sending a message, moving it to Trash, or marking it as spam depend on your settings. To approve each one yourself, check three things before you request a change: **Permission mode** in the message box, the connector's **Tool permissions**, and the approval mode of any scheduled task that uses Gmail.